**The triage came back rating the demand "weak." I've practiced a long time and that matches my gut, so can I treat it as our merit opinion?**

Not as a formal one. The `demand-received` skill in Anthropic's claude-for-legal litigation-legal plugin does not decide merit definitively. Its triage rating, which is one of substantial, debatable, weak or frivolous, is a read for triage that supports the decision on how to route the inbound demand letter.

According to the skill, a formal merit opinion lives with outside counsel or with more thorough analysis. The triage document marks the rating accordingly, with this flag beside it:

```
[SME VERIFY: counsel to confirm before relying on this]
```